A tutoring app runs on Claude Opus 5.5 through the Messages API. To keep long sessions tidy, its code rewrites older messages in the conversation before each new request. The developer wants to know what a move to Claude Opus 5.6 will cost and where to look first.

Prices are unchanged: Claude Opus 5.6 costs the same as Claude Opus 5.5. The app's settings for thinking and tool choice carry over too.

Two checks come first. One is the Claude Opus 5.6 data retention requirement. The other is whether the code edits earlier turns, which this app does. On Claude Opus 5.6, earlier turns must stay unchanged when thinking blocks are sent back, or the request can return a 400 error. The rewriting routine needs review before the ID becomes `claude-opus-5-6`.